**Q: Worst-case duration of a Claude API call in PHP when every attempt times out? And which exception do I catch?**

Multiply the HTTP client's timeout by (`maxRetries` + 1), then add backoff, the waiting time between attempts. The Claude API PHP SDK retries an attempt that timed out, so the timeout caps each try and doesn't cap the whole call. With a 10-second Guzzle timeout and the default `maxRetries` of 2, three attempts can use 30 seconds before backoff is counted. The call then throws `Anthropic\Core\Exceptions\APIConnectionException`.

```php
use Anthropic\Core\Exceptions\APIConnectionException;

try {
    $message = $client->messages->create(
        model: 'claude-opus-5-6',
        maxTokens: 1024,
        messages: [['role' => 'user', 'content' => 'Hello']],
    );
} catch (APIConnectionException $e) {
    // attempts timed out
}
```

The timeout in this calculation is the one on the HTTP client. The SDK's own `'timeout'` option isn't enforced.